**When a whole page of scan results goes missing**

One night, all scanned plugins in a list response show the same non-result. Flagging them all would be premature, because the Plugins API for Claude Enterprise might simply have no scan results available. For that run, the security job leaves out its `content_scan` tests on those plugins and records no change. A flag is warranted when a plugin is alone in reading this way, or when it persists over several consecutive runs. The reading to watch for is `scan_unavailable`.